**What's the minimum I have to pass to `/v1/organizations/analytics/summaries`, and how far back does it go?**

One query parameter is required on the Claude API's Get Activity Summaries endpoint: `starting_date`. Write it as YYYY-MM-DD and think of it as a UTC date. It marks the beginning of the range and is inclusive, so the day you name is the first one reported.

History is limited: `starting_date` cannot be earlier than 2026-01-01. A request that starts on the earliest permitted day and covers January looks like this:

```
GET /v1/organizations/analytics/summaries?starting_date=2026-01-01&ending_date=2026-02-01
```

The call needs an organization on a Claude Enterprise plan and an API key with the `read:analytics` scope.